To see how work in their own field might be split with an AI, a scientist can open claude.ai, begin a fresh chat and request simple but granular workflow diagrams: one real task each for ideas, data gathering, analysis and writing, with every step labeled and assigned to the person or the AI. Afterward they choose a turn given to AI that they would keep for themselves and a turn given to them that they would happily delegate. There is no right answer. This exercise comes from Claude Academy's beta course AI Fluency for Scientists.